**Which Java MCP weather tool returns which data**

Active alerts for a US state, each with an event type, affected area, severity, description and safety instructions, come from one tool of the Spring AI Java weather server for the Model Context Protocol (MCP): `getAlerts`, which takes a state code such as CA or NY. Temperature and unit, wind speed and direction, and a detailed forecast description for a pair of coordinates come from the other one, `getWeatherForecastByLocation`. Both are `@Tool` methods of `WeatherService` that return a `String`, and the server has no further tools.